**How to start a differential expression analysis in Claude**

1. **Prepare the data files.** Claude needs quantitative genomics data as CSV or TSV files. Differential expression results and normalized counts both work, as does other quantitative genomics data. These files are the required context. Connecting a research database is optional.

2. **Upload the files to the chat.** Click the (+) button in the chat bar and browse to the files. Dragging them into the chat box area and dropping them there works too.

3. **Write a prompt with three parts.** Say what the attached dataset is, name the focus, and list the outputs you want. For a single-cell liver dataset, the prompt could read:

```
The attached single-cell dataset describes gene expression differences
between adult and pediatric liver samples. I want to focus on the
parenchymal cells. Please go through the differentially expressed genes,
create a heatmap, and identify pathways or sets of genes that are
enriched in each sample.
```

   Naming the focus matters when the dataset was published with another emphasis. A study built around the immune system can be reopened around parenchymal cells if the prompt says so.

4. **Stop at a checkpoint.** Treat the first round as exploratory analysis and visualization, then review the patterns that come back before asking for more.

5. **Go deeper on selected pathways.** Once a result looks interesting, such as a strong extracellular matrix signal in one group, ask Claude to concentrate on it. Building the analysis incrementally lets you steer toward the most interesting findings rather than attempting everything in one request.